**One thread has stopped while another is still working**

Suppose a budgeted multiagent session hits its spending ceiling, and you see one thread paused while another continues to complete a request. This is expected in the Claude Managed Agents beta. Although every thread draws on the same session budget, pausing happens thread by thread, and a request already in flight is allowed to complete. The thread that has paused at the cap carries the stop reason `budget_reached`.